**Groups for role-based permissions in Claude Enterprise**

Groups are the collections of members to which Claude Enterprise custom roles are assigned. They can be created manually in Claude, synced from an identity provider (IdP) via SCIM, or produced by both methods simultaneously. An organization that plans to use IdP groups from Okta, Entra ID, or another provider needs SCIM directory sync configured. The choice of method should be made before starting the role-based permissions setup.